# Worked Example: From Directory to eDiscovery Queries in the Claude Compliance API

Seeding eDiscovery user lists is one of the main uses of the Compliance API's directory endpoints, which expose a Claude Enterprise organization's linked organizations, users, roles, and RBAC or SCIM-provisioned groups with their members. The typical flow has three stages: list users, filter them against your own external records, and pass the surviving IDs to chat and project queries.

**List.** With a Compliance Access Key that has `read:compliance_user_data`, request the users of one organization:

```bash
curl --fail-with-body -sS -G \
  "https://api.anthropic.com/v1/compliance/organizations/91012d09-e48b-438e-a489-1bebfd8fa6f9/users" \
  -H "x-api-key: $ANTHROPIC_COMPLIANCE_ACCESS_KEY" \
  -H "anthropic-version: 2026-10-21" \
  --data-urlencode "limit=500"
```

The results are paginated and sorted by organization join date, ascending. A record looks like this:

```json
{
  "id": "user_01WxYzAbCdEfGhJkMnPqRsTu",
  "full_name": "Priya Sharma",
  "email": "priya@example.com",
  "organization_role": "admin",
  "created_at": "2025-06-01T10:00:00Z"
}
```

Repeat the call for each organization of interest.

**Filter.** Suppose the external records include `priya@example.com`. The match yields `user_01WxYzAbCdEfGhJkMnPqRsTu`.

**Query.** That ID goes into `user_ids[]` when retrieving chats and messages or listing remote sessions, and into `actor_ids[]` on the Activity Feed. The local session list offers no user filter, so compare the ID with `user.id` on each session object.

**A missing person.** If someone in the external records has no match, one possible reason is removal from the organization. The list holds active members only, and removal takes effect on it immediately. The Activity Feed still serves that person's past activity, under the same `user_...` ID, for the full retention window.